Users who want to create an account with a supported plugin, or log in to one, can do so with their Claude account, and plugin developers can offer Claude as one of their sign-in options. Anthropic announced this capability on December 16, 2026, releasing it as a beta that day. Its name is Sign in with Claude, and it applies to plugins, which link Claude with outside apps and tools.